At the end of a run, growth-pulse, a skill in Anthropic's Small Business plugin, has Claude state what the pulse found in one line, then suggest the single most relevant next step and at most two others. "What should I promote" runs `content-strategy` when the recommended actions point at content or promotion. "Fill my funnel" runs `/grow-pipeline` when the funnel is the problem. "How's the business doing" runs `business-pulse`, the finance-side twin. Three offers is the maximum, and one the owner declined earlier in the session is never repeated.